**Q: Timing question. After an Admin API sign-out in Claude Enterprise, how long until apps connected through OAuth lose access?**

Almost always immediately, and within an hour at most. The beta request `POST /v1/organizations/users/{user_id}/sign_out` ends the OAuth tokens issued for your organization, whichever app holds them. Claude Code is one such app, third-party apps are others, and each must sign in again afterward.

For an incident timeline, use the one-hour ceiling rather than the typical case: a token that still works shortly after the call is within the allowed window. This applies only to tokens issued for the organization that sent the request. Tokens for the person's other organizations, and tokens issued to their account itself, aren't ended by your call.